Among the Enterprise Frontier Safeguards (EFS) guides for companies that serve Claude to their own customers, the one called "Set up your organization" handles three items: the terms, the bucket, and the workspaces. This setup is performed once. EFS is in beta and is available under the company's agreement with Anthropic. The guide is at https://platform.claude.com/docs/en/manage-claude/enterprise-frontier-safeguards/platforms-set-up. A company that doesn't serve Claude to customers follows "Set up Enterprise Frontier Safeguards on Claude Platform" instead.